A 403 or 404 error can come back when a platform registers an endpoint for organization webhooks, and the webhook registration fixes address both. Access usually isn't something to request: organizations approved to offer Enterprise Frontier Safeguards (EFS) generally don't need to ask, though these webhooks exist only on Claude Platform. To subscribe to customer status changes with the API, the platform lists `user_profile.program_status_updated` in the field spelled `enabledEvents` in Java and PHP, `EnabledEvents` in C# and Go, and `enabled_events` elsewhere.